A support-software team has a new link from Claude to its ticket server running and tested, yet agents are still set up with the old address. The developer hoped the switch would be invisible.

Members have to take part. Replacing an MCP tunnel marked "This is a beta tunnel" in Claude Enterprise produces a new domain, and the new domain gives each connector a new URL.

First, an Owner adds each connector that wasn't added during setup, while the old ones stay in place. Next, the developer asks members to connect again. Only after members connect does cleanup begin: in **Organization settings > Connectors** in claude.ai, an Owner removes each custom connector that points at the old domain. Stopping the old install comes after that removal.